# Porting tracing habits from Python to the Anthropic C# SDK

A developer who knows OpenTelemetry tracing in the Anthropic Python SDK will find four points to relearn or confirm in C#.

**Turning off header propagation.** In Python, `Anthropic(open_telemetry={"propagation": False})` stops the SDK from sending trace context and baggage headers, and the SDK still emits spans. It suits an application whose HTTP client instrumentation sends those headers already. C# is the one SDK without this option.

**Getting `user.id` onto Claude API spans.** The end user's ID travels in baggage, the key-value pairs in the W3C `baggage` header. Other SDKs need the W3C baggage propagator registered with OpenTelemetry, and TypeScript needs a context manager too. C# doesn't need the baggage propagator registration. The remaining causes of a missing `user.id` apply in C# as everywhere: the API drops an ID that contains an email address, and it doesn't set the attribute for organizations with a HIPAA or FERPA data-handling restriction with Anthropic.

**Following a call into an MCP server.** While the SDK calls an MCP tool, the SDK's tool span is the current span. The C# `ModelContextProtocol` package sends the trace context to the server in `_meta`, as Python's `mcp` package does from version 2.0. The server's spans join your trace under the tool span only if the server reads that context. The TypeScript, Go, Java, Ruby, and PHP MCP SDKs don't send it on their own.

**Capturing streamed responses.** Content mode records prompts and responses in spans. For a stream, the response is captured only through a specific method: `Messages.CreateStreaming()` in C#, matching `messages.stream()` in Python. The same role belongs to `Messages.NewStreaming()` in Go, `messages().createStreaming()` in Java, `messages->createStream()` in PHP, and `create_stream(params).accumulate()` in Rust.